**Getting query engines out of two indices**

Before a router can choose between indices, each one needs a query engine. In the Claude Cookbook's March 1, 2024 Python notebook on LlamaIndex's `RouterQueryEngine` with Claude, the engine for specific-context questions comes from the vector index without any options. The engine for summarization comes from the summary index with the `tree_summarize` response mode and async use switched on. Both are produced by the index method `as_query_engine`. Here `vector_index` is a `VectorStoreIndex` and `summary_index` is a `SummaryIndex`:

```python
vector_query_engine = vector_index.as_query_engine()

summary_query_engine = summary_index.as_query_engine(
    response_mode="tree_summarize",
    use_async=True,
)
```